**Q: We gate approvals on `claude/code_review`. How do I control who gets to close the Important findings and flip a `fail` to `pass`?**

Name those people in your Claude Approvals policy's `findings` lists. The policy file is `.claude/approvals.yml`.

Here is why it matters. The prebuilt classifier `claude/code_review` answers `fail` when a Code Review finished with an Important finding open and `pass` when it finished with none open. Closing the Important findings can therefore turn `fail` into `pass` and make a condition such as `if: "claude/code_review = pass"` true. The `findings` lists are where you choose who can do that. Claude Approvals is in public beta for organizations on Team and Enterprise plans.